# "Complete" Versus Ready to Start: Reading the Skill's Final Status

The clinical-trial-protocol skill in the healthcare plugin of Anthropic's anthropics/healthcare repository marks a protocol as complete at the end of Step 5. Its completion summary separately describes what remains before a study can begin. The two statements cover different things.

**What "complete" covers.** The final step writes `protocol_status` "complete" and `final_protocol_file` "waypoints/protocol_complete.md" into `waypoints/intervention_metadata.json`. It also records the workflow's six finished steps:

```json
"completed_steps": [
  "00-initialize-intervention",
  "01-research-protocols",
  "02-protocol-foundation",
  "03-protocol-intervention",
  "04-protocol-operations",
  "05-concatenate-protocol"
]
```

Every entry names a step of the skill's own workflow. None of them names an outside review.

**What readiness requires.** According to the summary, the document is a draft meant only for planning and discussion. On the scientific side, study initiation requires biostatistician review with sample size validation, clinical expert review of the design and endpoints, and site investigator review. On the oversight side, it requires an FDA Pre-Submission meeting or IND/IDE feedback, IRB review and approval, and legal and regulatory review. Two items concern unfinished content: the sponsor must complete all [TBD] items, and the data safety monitoring plan must be finalized.

**What the draft is not.** The summary rules out four readings. The protocol is no guarantee of regulatory success, it is not the final study protocol, it gives no medical or clinical advice, and it carries no regulatory approval or authorization. Before a team proceeds with clinical study planning, the skill strongly recommends professional consultation with biostatisticians, clinical trial experts and regulatory affairs specialists.